**The `workflow_run.*` events in Claude Managed Agents**

The `workflow_run.*` namespace in Claude Managed Agents has seven event types. `workflow_run.created` reports a new workflow run. `workflow_run.status_running` and `workflow_run.status_idle` report that it is running or idle, and `workflow_run.status_ended` reports that it ended and carries `result`. `workflow_run.phase_started` and `workflow_run.phase_ended` mark the boundaries of one of the run's phases. `workflow_run.error` reports either an error of a run or a start that the server refused.